**Q: Users upload a recording on our hosted web page, the page shows a 504, and later our server log shows that the Zoom Scribe call came back 200. How should we structure this?**

The Scribe runbook in the partner-built Zoom plugin for Claude identifies this pattern as a browser/edge timeout race and says to poll by request ID instead of assuming failure. When fast mode (Scribe's one-short-file mode) is exposed through a hosted browser UI, the runbook prefers an async wrapper. The browser uploads once, the backend returns `202` with a request ID, and the frontend polls for completion. This design avoids losing successful transcriptions to edge/client timeout races.